**Sometimes I want to see the actual report inside PocketSmith rather than read Claude's answer. Is there a shortcut for getting there?**

There is. With PocketSmith Complete Access, the Claude marketplace connector for the PocketSmith personal finance software, you describe the report you need to see in PocketSmith, and you get back a deep link to that exact report. A deep link points to a specific place inside an application instead of its front page, so following it takes you to the report you described. PocketSmith presents the feature in its listing as a way to jump from Claude to PocketSmith.